A successful response can hide an unstored thread. This happens on the Claude API when you try to rescue an in-progress async tool call by sending a create request that keeps the older messages ahead of a summary from threshold compaction (beta): the reply arrives without any warning, then every continue request gets a 404. Moving the call's turns behind the summary does not work either, because later results are still not accepted. A thread that begins at a `compaction` block has no knowledge of running calls.